**`claude-sonnet-4-6[1m]` in Claude Code**

`claude-sonnet-4-6[1m]` is the option that opens the 1M token context window, the amount of content the model can take in, for Claude Sonnet 4.6 in Claude Code. It is selected with this command:

```
/model
```

Across the paid Claude plans (Pro, Max, Ultra, Team, Enterprise), usage credits must be enabled to access it. Usage-based Enterprise plans are the one exception and do not need usage credits enabled for this option.